**Discernment, in a study context: what am I evaluating?**

Your own learning. Claude Academy's AI Fluency for Students course describes Discernment in a learning context as honestly evaluating whether you are truly learning or just along for the ride. It is one of the course's 4Ds, together with Delegation, Description and Diligence. After a study session with Claude or another AI assistant, the question to ask yourself is whether you understand the material or merely followed while the AI did the thinking. The same course says you must be able to explain and apply everything you submit, so trying to explain a concept in your own words is one way to make that honest check.